**`StorefrontBackend` (commerce-agents)**

`StorefrontBackend` is defined in `backend.py` of the `shopping_agent` package, which lives at `shopping-agent/core` in Anthropic's anthropics/commerce-agents repository. It is the piece that a deployment of the shopping agent implements. It has 11 required methods, plus three more:

```
get_account_context
get_disclosure
checkout_handoff
```

The same module also defines `NotOffered` and `Unavailable`, which describe two different reasons an item cannot be supplied.